**`mount_path_conflict_error`**

`mount_path_conflict_error` is a `session.error` type in beta Managed Agents sessions on Amazon Bedrock. It means the `mount_path` of an `s3_mount` or `s3_object` is at, above, or under a mount that the sandbox already holds. One exception applies: an `s3_object` placed under storage kept for this session alone, such as AgentCore session storage, is not a conflict. `retry_status` is always `exhausted`, and retrying cannot clear the error. Create a new session with another path, or change the sandbox.